# Design note: temp space and memory for Claude Code on a shared Linux build host

**Goal.** Put Claude Code's temp files on a larger volume and keep tool commands within a memory cap.

```bash
export CLAUDE_CODE_TMPDIR=/mnt/scratch
export CLAUDE_CODE_TOOL_MEMORY_LIMIT=8G
export CLAUDE_CODE_TOOL_MEMORY_CGROUP_EXCLUDE=mcp,lsp
```

**Temp directory.** The override replaces `os.tmpdir()`, the default on Linux and Windows (macOS uses `/tmp`). Files land in `/mnt/scratch/claude-{uid}/`; on Windows the suffix would be `/claude/`. We export it in the shell because project and local settings ignore it. User or managed settings would also work.

We chose a short path on purpose. Claude Code's own temp files always follow the override, but Bash subprocesses may not. On macOS and Linux, a long override causes sandboxed Bash subprocesses to receive a short fallback `$TMPDIR` under the system default, since some tools fail on long temp paths. Unsandboxed Bash commands inherit the shell's `$TMPDIR` when it is set.

**Memory cap.** `CLAUDE_CODE_TOOL_MEMORY_LIMIT` works on Linux and WSL from v2.1.233. It covers Bash and PowerShell tool commands, with Monitor tool commands added in v2.1.246. The value is plain digits with an optional `K`, `M`, `G` or `T`; a bare number means bytes, and `0` or `off` disables the cap. Operators should relaunch `claude` after changing it, because once the first process started has turned the cap on or off, a new value applies only at the next launch.

**Exclusions.** `CLAUDE_CODE_TOOL_MEMORY_CGROUP_EXCLUDE` (Linux and WSL, v2.1.246 or later) lists, comma-separated, the process kinds left outside the cap. We considered `none`, which caps every kind, and `all-new`, which caps only Bash, PowerShell and Monitor tool commands. No list can exempt those three.